A leftover key in the environment can displace the token that an IP allowlist write needs. In a Claude Console organization, keys are for reading the list via the beta Admin API: a Console Admin API key works, as does a personal or service account key with no workspace scope whose linked account holds the admin role. An `org:admin` access token also reads, and replacing the list is done with an access token. Given both variables, the SDK and `ant` CLI choose `ANTHROPIC_API_KEY`, so clearing it is what makes them send `ANTHROPIC_AUTH_TOKEN`.